Uniform Claude behavior across a Slack workspace comes from a single change on the workspace itself. Channels without their own value for that setting pick it up, and channels with their own value keep it. Only instructions combine, with the channel's text added to the workspace's. The Python method for this is `client.beta.organization.claude_tag.slack_workspaces.update`, called with the workspace's `slws_` ID, which List Slack Workspaces returns. It belongs to the Claude Tag API, a beta that only Claude Enterprise organizations can use.